After a few rounds of edits to a Claude API agent's instructions, the eval reports solid progress on train and no movement on the test cases kept aside. Look at how the two sets were formed. If train was assembled from the lowest baseline scorers, chance recovery and fixes aimed at pathological cases would produce exactly this pattern. It is the characteristic symptom of a split selected by baseline score instead of drawn at random.